A new salesperson at a small AI startup keeps meeting large-company buyers who like the demo but hesitate to try something unfamiliar. He wonders how other young vendors earn that confidence. Spring.new, which lets business teams build custom applications through natural language prompts, points to where it runs its model. According to Anthropic's customer story, running Claude on Google Cloud's Vertex AI provided the enterprise-grade security that Spring.new's customers required. CEO Amitay Gilboa explained, "Google Cloud helps us gain trust with enterprise customers. It's about building trust and allowing them to know they're doing something new but in a safer environment." Enterprise security and compliance was one of Spring.new's three reasons for selecting Claude on Vertex AI after it evaluated multiple AI models.